`org_security_control_attestation_updated` is an activity type in the Activity Feed of Anthropic's Compliance API. The feed uses it to record changes to attestations on the Security posture page, where an attestation is the value that an organization saves for a security control. These activities can be ingested into a security information and event management (SIEM) system.